A compliance lawyer has only a vendor's glossy brochure for a new customer support tool and expects to be handed a questionnaire to forward to the product team.

Step 2 of the aia-generation skill, in Anthropic's ai-governance-legal plugin, works differently. Intake for an AI impact assessment is a conversation, not a form to send out, and it happens before anything is written. On the system itself, the skill has Claude ask:

- What the AI does, in plain language and not marketing copy.
- Which model or vendor powers it, and whether it is fine-tuned or off-the-shelf.
- Where it sits in the workflow.
- What the output is: generated text, a score, a classification, a recommendation, or an action.

The brochure's wording won't answer the first question, so she needs a plain description.